# How to set up sentry-autofix by hand and connect webhooks

These steps configure sentry-autofix from anthropics/claude-quickstarts, in which a Claude Managed Agents session fixes a Sentry issue and opens a pull request.

1. **Prepare GitHub.** Confirm that a ruleset on the default branch requires a pull request. Issue a fine-grained token for that single repository, with read and write on Contents and Pull requests and the Workflows permission off.

2. **Run the setup commands.**

```bash
ant auth login
npm install
./agents/setup.sh
$EDITOR .env
```

In `setup.sh`, `ant apply` creates the agent, environment and vault, and `npm run sentry-login` then stores the OAuth credential that webhook-started sessions need. The login prints a URL, gets a grant with PKCE, and saves the access and refresh tokens in the Anthropic vault, so no Sentry token lands in `.env`, on a command line, or in the agent prompt. What you do set in `.env` is `GITHUB_REPO_URL`, `GITHUB_TOKEN` and `SENTRY_CLIENT_SECRET`.

3. **Create the webhook.** In Sentry, open Settings > Developer Settings and create an internal integration. Subscribe it to the `issue` resource and set its webhook URL to a tunnel pointing at port 3000. Copy its Client Secret, with which Sentry signs each delivery, into `SENTRY_CLIENT_SECRET`.

4. **Run it.**

```bash
npm run fix -- SHOP-1A
npm run dev
```

The first command fixes one issue by short ID without a webhook. The second listens on `http://localhost:3000/webhooks/sentry` for new issues.

5. **Handle the lockfile.** The quickstart ignores `claude-lock.json`, since the IDs in it belong to your organization. For your own project, the README says to commit it so that teammates and CI update the same resources.